If Claude API calls pass through a gateway or proxy that looks only at `X-Api-Key`, a valid key can still end in a 401. The cause lies in the client release: Anthropic SDKs and the `ant` CLI, in releases whose default API version is `2026-10-21`, put the key in `Authorization: Bearer` (Microsoft Foundry clients do not). Update the gateway so that it reads the `Authorization` header.